**Summ and its Claude marketplace connector**

Summ is a crypto tax service. According to its listing on the Claude marketplace, it takes transaction history from three kinds of places, namely exchanges, wallets and blockchains, and turns that history into accountant-ready crypto tax reports.

The marketplace entry offers a connector, a link that gives an AI assistant direct access to a user's Summ account. After connecting, the user can review crypto transactions, resolve reconciliation issues and check tax reports in plain language. The listing describes this as working through the data "by asking rather than clicking."

Reconciliation here means sorting out gaps and inconsistencies in the transaction record. The listing names three reconciliation issues that a user can ask the assistant to find and work through:

- missing purchase history
- negative balances
- unpriced transactions

The listing also states who the connector is meant for. It says the connector is built for people with "messy portfolios," which it spells out as years of history, multiple exchanges, and DeFi (decentralized finance) activity across several chains. A second audience is professional: the listing calls the connector equally useful for accountants who are reconciling a client's data before lodgement, meaning before the tax filing is submitted.